A photo studio's admin tool builds a spreadsheet of its Claude message batches and wants to write rows in chunks, saving after each group instead of handling items as one continuous run.

Page-level control in the Anthropic Go SDK comes from `.List()` methods. Each call fetches a single page, with the items in `page.Data` and a `GetNextPage()` helper for moving on:

```go
page, err := client.Messages.Batches.List(context.TODO(), anthropic.MessageBatchListParams{
	Limit: anthropic.Int(20),
})
for page != nil {
	for _, batch := range page.Data {
		fmt.Println(batch.ID)
	}
	// save this group of rows here
	page, err = page.GetNextPage()
}
if err != nil {
	panic(err.Error())
}
```

The loop stops once `page` is `nil`, and `err` must be checked afterward. When page boundaries don't matter, `.ListAutoPaging()` iterates over items from all pages instead.